Only one kind of value is valid for `organization_id` when requesting Security posture results from Claude Platform's Compliance API: the `uuid` of a linked organization. That `uuid` comes from the List organizations call and looks like `91012d09-e48b-438e-a489-1bebfd8fa6f9`. It goes into the path `/v1/compliance/organizations/{organization_id}/security_posture`. Supplying anything else in that position, such as a name or the UUID of an organization that is not linked, produces a 404 response.